A scheduling-software company has long held two arrangements with Anthropic: a Business Associate Agreement (BAA) and Legacy Zero Data Retention (ZDR). It is launching a Claude assistant for retail chains that want to choose who holds their safety data. The developer plans to declare the existing organization free of protected health information (PHI) and carry on there.

That plan should change. The feature is Enterprise Frontier Safeguards (EFS), which stores safety data in a bucket held by the vendor or its customer, and offering it to customers is in beta on Claude Platform. A company with both a BAA and Legacy ZDR uses EFS in a new organization.

The developer must not confirm that the current organization is PHI-free. This holds for both routes by which the confirmation could be given: the Verification Portal and the Anthropic account team.